**Q: I usually rewrite a stakeholder's question in analyst terms before giving it to Claude Cowork. Is that right?**

Paste it verbatim instead. Their exact words keep the answer aimed at what they asked, in the terms they used. Also ask "what's driving the move" to get the breakdown behind the number: which segment, which change, which date. Finally, request something reusable, such as a chart spec the asker can refresh themselves. This prompt does all three:

```
Here's the question from the business: "Why is gross margin down in EMEA this quarter?" Write the SQL to answer it, run it against the warehouse, and tell me what's driving the move. Then give me the chart spec to add to the dashboard so nobody has to ask again.
```